**Code review: credential handling in an MCP Tunnels Helm install script**

This script deploys MCP Tunnels (private beta), which connects Claude to MCP servers in a private network.

```shell
CHART=oci://us-docker.pkg.dev/anthropic-public-registry/charts/mcp-tunnel
read -rs API_TOKEN && export API_TOKEN

helm template mcp-tunnel $CHART --version 0.1.0 -n mcp-tunnel \
-f values.yaml --set api.token="$API_TOKEN" > rendered.yaml

helm install mcp-tunnel $CHART --version 0.1.0 \
-f values.yaml --set api.token="$API_TOKEN"
```

**Keep:** reading the token into an environment variable before installing is the intended approach. This is the Tunnels API token, generated at claude.ai → Organization Settings → Connectors → Tunnels API.

**Change the render step.** The real token is unnecessary there. The chart requires `api.token` to render, yet `helm template` does not call the API. Use a placeholder, then vet `rendered.yaml` as you would any third-party manifest:

```shell
helm template mcp-tunnel $CHART --version 0.1.0 -n mcp-tunnel \
-f values.yaml --set api.token=placeholder > rendered.yaml
```

**Add a namespace to the install.** A dedicated one is recommended for isolation: add `--namespace mcp-tunnel --create-namespace`.

**Add a revocation step.** Setup uses the API token to provision the tunnel and register your CA certificate, and the MCP Gateway (the Anthropic-provided component that routes requests to your servers) does not need it at runtime. Revoke it when the install completes. Passing it with `--set` keeps it out of `values.yaml`, but Helm still records it in the release history.

**Plan for the other credentials.** The tunnel token and the TLS private keys also need protection. Someone who obtains the tunnel token plus either TLS private key could impersonate your gateway and read MCP request payloads, OAuth tokens included. Apply your organization's requirements for file permissions, encryption at rest, and secrets management.